**So Prosper Global has already rolled Claude out to CARM feedback staff in every country, correct?**

No. At the time of Claude's customer story on Prosper Global, a global humanitarian organization, the use of Claude in its Community Accountability Reporting Mechanism (CARM), the channel for community feedback, was still in testing. The planned next step was to move CARM from testing into a real rollout, taking the shared Claude Project to feedback staff in more countries. The team was working toward a project holding the CARM grading guidance and standard prompts. Nayid Orozco, AI Solutions and Delivery Manager at Prosper Global, said, "We are still in a testing phase here, not a fully integrated production system." The team was expanding only as testing gave it confidence.